**Q: I'm new to the Claude platform's beta Compliance API. What do the Review endpoints cover, and where are they?**

They all sit under `/v1/compliance/review`, and they deal with three resources. Review cases, under `/cases`, can be listed, read individually and responded to. Review notices, under `/notices`, are Anthropic's notices to your organizations and can be listed or read one at a time. Review items, under `/items`, are messages that Anthropic flagged for your organization to review, fetched by ID.

```
GET  /v1/compliance/review/cases
GET  /v1/compliance/review/cases/{case_id}
POST /v1/compliance/review/cases/{case_id}/respond
GET  /v1/compliance/review/notices
GET  /v1/compliance/review/notices/{notice_id}
GET  /v1/compliance/review/items/{item_id}
```

Five of these six beta endpoints use `GET`. The single `POST` is the one for responding to a case.